**Which Claude Desktop versions saved the API key unencrypted**

Whether a saved third-party inference API key was encrypted on disk depends partly on the Claude Desktop version. Releases earlier than 4.4212.0 stored the key without encryption. Encryption tied to the saving OS user account now applies when the app has access to the device's secure storage. The files in question are the ones in the `configLibrary/` directory.